Before her company adopts a dependency, a procurement analyst asks who would answer for losses if a piece of bundled code malfunctioned. One piece on her list is the query string code in `src/internal/qs` of anthropics/anthropic-sdk-typescript, a vendored copy of neoqs.

The BSD 3-Clause License in `src/internal/qs/LICENSE.md` addresses this in its disclaimer. It states that the copyright holders and contributors provide the software "AS IS" and that any express or implied warranties are disclaimed, including the implied warranties of merchantability and fitness for a particular purpose.

It also says the copyright holder or contributors shall in no event be liable for direct, indirect, incidental, special, exemplary or consequential damages arising from use of the software, even if advised of the possibility of such damage. Its examples include loss of use, data or profits, and business interruption. She records these terms as the license's own statement about that directory's code.